Once a package has been released, the supplier side of a sourcing job still involves an email to each supplier, chases, restatement requests, a comparison and a recommendation. In the Claude for Manufacturing plugin (anthropics/claude-plugins-official), that loop belongs to the skill named `supplier-quote-request`. Two points in it are singled out by `approval-gates.md`, the file of approval rules shared across the plugin: the send gate, where drafted emails pass to the buyer, and the selection record, where the buyer's decision is noted.